**Q: We review a different law firm every few weeks. Do I really have to re-explain our setup to Claude Cowork each time?**

No. After you select your working folder with Add folder in the Claude desktop app, save it as a project. The working folder is the one on your machine that holds your outside counsel billing guidelines and matter budget tracker. Once it is saved as a project, your guidelines, instructions and memory stay attached for the next firm review. Claude reads from that folder and writes the variance table and talking points back to it.